The `initial_events` list, introduced for Claude Managed Agents on July 22, 2026, is passed when a session is created:

```http
POST /v1/sessions
```

It holds up to 50 events, of the types `user.message` and `user.define_outcome`. When the list is non-empty, the agent loop starts within the creation call itself, so the application does not have to send events in a separate request to get work going.